**Will this payload fit? Three Messages requests on six platforms**

Suppose an application produces Messages requests of 25 MB, 31 MB, and 100 MB. Whether each one fits depends on where Claude is called.

| Platform | Operator | Limit | 25 MB | 31 MB | 100 MB |
| --- | --- | --- | --- | --- | --- |
| First-party Claude API | Anthropic | 128 MB | fits | fits | fits |
| Claude Platform on AWS | Anthropic | 32 MB | fits | fits | too large |
| Claude Models on Google Cloud (Anthropic managed) | Anthropic | 32 MB | fits | fits | too large |
| Microsoft Foundry (Azure) | Anthropic | 32 MB | fits | fits | too large |
| Claude Models on Google Cloud (Google managed) | Partner | 30 MB | fits | too large | too large |
| Amazon Bedrock (AWS) | Partner | 20 MB | too large | too large | too large |

The 128 MB and 32 MB figures cover Token Counting as well as Messages. Amazon Bedrock is documented as both Claude in Amazon Bedrock (`bedrock-mantle`) and Claude on Amazon Bedrock (`bedrock-runtime`). Check each cloud platform's documentation for current values.

On the first-party Claude API, other endpoints have other ceilings: the Files API takes up to 500 MB, the Message Batches API up to 256 MB, and the beta Sessions, Agents, and Environments endpoints up to 32 MB. Going over any first-party limit yields a 413 `request_too_large` error.

If a particular request needs a support ticket, quote its `request-id` response header, a globally unique value like `req_018EeWyXxfu5pfWkrYcMdjWG`. Responses from Claude Platform on AWS carry a second ID, `x-amzn-requestid`, in addition.